**Self-check: true or false on EFS bucket access**

Each statement concerns the IAM roles that Anthropic uses in an Amazon S3 bucket set up as customer-owned storage for Enterprise Frontier Safeguards (EFS, in beta), where a workspace's Sealed Safety Data is kept in your AWS account.

**1. The `maintenance` role can erase an old version under `slab/`.** False. It can read and write objects and place delete markers on them under `slab/`, `media/`, and `slab-manifest/`, but removing an object version is something it never does.

**2. The `maintenance` role has no reach beyond those three prefixes.** False. It lists `inventory/` and reads the reports there, reads the bucket's configuration, and can list unfinished multipart uploads wherever they are in the bucket. On the KMS key it has `kms:GenerateDataKey` and `kms:Decrypt`.

**3. The `media-erasure` role works without the KMS key.** True. It has no key permissions, and its work is limited to listing `media/` and permanently deleting object versions under it.

**4. `media-erasure` also applies to `safeguards-data/media/`.** True. Five roles, `ingest`, `read`, `maintenance`, `media-erasure`, and `verify`, carry their permissions over to matching prefixes under `safeguards-data/`. The bucket policy and lifecycle rules cover those prefixes.

**5. The `review` role can edit your team's responses.** False. Under `review-responses/` it only reads and lists.

**6. The `review` role can permanently delete what it writes.** True. It writes Safety Cases to `review-cases/` (which it also reads and lists), summaries to `review-summaries/`, and Safety Notices to `review-notices/`, and it can delete each permanently. It has `kms:GenerateDataKey` and `kms:Decrypt`, and Transcripts are unreadable to it.